The `/archive` endpoint of a scheduled deployment in Claude Managed Agents (beta) performs a terminal action.

```
POST /v1/deployments/{deployment_id}/archive
```

After this ArchiveDeployment call, the cron schedule that was running the agent stops, and the deployment becomes immutable. A developer who might want the schedule again should send the request to `/pause` on the same deployment, since PauseDeployment is reversible and `/unpause` resumes from the next occurrence.